Some messages to a pet food subscription shop fit no tidy box: "My cat won't touch the new bag, the old one came torn, and I'm not sure I want next month's." The existing classifier either guesses badly or marks such notes "miscellaneous," and a staff member re-sorts them by hand every afternoon.

This is typical of traditional ML systems, which often struggle with outliers and ambiguous inputs, frequently misclassifying them or defaulting to a catch-all category. Claude is better at interpreting context and nuance in support tickets, so it suits teams that want to handle edge cases more effectively.

The developer routes tickets with a classification prompt on the Claude API. The potential gain is fewer misrouted or unclassified tickets that require manual intervention. That reduction is possible rather than guaranteed, so the shop should evaluate the routing and see how much hand-sorting remains.